A receiving clerk is asked which delivery of aluminum sheet a defective batch came from. His plant runs Infor M3, and the delivery records he opens show no batch identifier to match on.

The root-cause-capa skill in Anthropic's Claude for Manufacturing plugin anticipates this gap. It reads work orders, lots and material receipts from the ERP, and it notes that Infor M3 receipts carry no lot, pointing to `../../shared/erp-connectors.md`. The skill therefore asks for the lot-to-receipt link and treats that link as unverified until it is confirmed.

The clerk can expect a question from Claude about which receipt belongs to the lot. This fits the skill's wider rule on traceability: "A join is a join only when the data carries it."